A default region does not exist for Claude Platform on AWS. The beta SDK client (`AnthropicAWS` in Python, `AwsBackend` in Java) uses a region for two purposes: signing requests with AWS Signature Version 4 (SigV4) and building the base URL. When the client needs a region and finds none, it fails with an error. One combination needs no region at all: authentication with an API key, together with a base URL supplied in the `ANTHROPIC_AWS_BASE_URL` environment variable.